Reviewing his VS Code settings, a backend developer finds two terminal entries he doesn't recall adding. They appeared after he fixed Shift+Enter for the Claude Code CLI.

They come from `/terminal-setup`. In VS Code, Cursor, and Devin Desktop, that Claude Code command does more than install the Shift+Enter keybinding; it also updates two editor settings:

- `terminal.integrated.gpuAcceleration` is set to `"off"`, which prevents garbled text in the integrated terminal.
- `terminal.integrated.mouseWheelScrollSensitivity` is set for smoother scrolling in Claude Code's fullscreen mode.

If he wants GPU acceleration back, he restores the value and reloads the editor window:

```json
"terminal.integrated.gpuAcceleration": "auto"
```

Before undoing it, he should remember that the `"off"` value is there to prevent garbled text in the terminal. Zed and Alacritty before 0.16 also use `/terminal-setup` for Shift+Enter, but these two settings apply to VS Code, Cursor, and Devin Desktop.